An engineering manager, Adaeze, is assigning tasks before launching Claude Gateway on Cloud Run. She assumes that running the Terraform module from the anthropics/claude-code repository will also connect the office network to the service, and she asks who needs to be involved.

Her network team does. Office clients reach an internal-ingress gateway through a Private Service Connect endpoint for Google APIs, a Cloud DNS private zone for `run.app`, and on-prem routing to that endpoint. This networking is owned by the operator or network team, and Cloud Run does not create it. The Claude Gateway Terraform module leaves it out as well, because it is normally managed centrally in the network/hub project.

The module's README advises validating that these pieces are in place before relying on internal ingress, so Adaeze schedules that check with the network team ahead of launch.